Thinking depth, tool call count, turn duration, and token use on Claude Fable 5.2 all respond to one control. When a developer wants an agent to spend fewer tokens, or to think more on a hard problem, the setting to adjust is the effort level. Its possible values are `low`, `medium`, `high`, `xhigh`, and `max`, and choosing among them should happen together with work on the prompt.